An industry analyst is writing about how AI vendors serve large businesses. She poses a question for her report: must a vendor choose between keeping no customer data and being able to catch people who abuse its models?

Anthropic's offering on this point is Enterprise Frontier Safeguards, abbreviated EFS. In an article dated September 1, 2026, titled "Developing Enterprise Frontier Safeguards with our customers," Anthropic said that EFS combines the privacy of zero data retention with state-of-the-art safeguards for detecting misuse. It is presented as providing both together instead of one in exchange for the other. As the title indicates, Anthropic described developing EFS with its customers. The phrase "state-of-the-art" is Anthropic's own characterization, so the analyst should attribute it to the company.